Concentrating on the highest-value uses, for both the company and its customers, was the next step World Wide Technology named once it had hundreds of Claude uses running. That meant deciding on levers, constraints and governance, in order "to really focus on the efforts that are providing the most value to the organization." Those words, from Anthropic's case study, belong to Marc DeSantis, the Senior Director responsible for WWT's AI Center of Excellence, who likened the period so far to a year-long hackathon.